It may seem natural to add Anthropic somewhere in the permission screens while creating an AWS KMS key for Claude's customer-managed encryption keys (CMEK), but nothing goes there. Key administrators, key users and **Other AWS accounts** all remain empty. Both the customer account's admin control and Anthropic's access are defined by a single document pasted over the wizard's whole policy: the key policy.